**Identifying repository entries the organization cannot use (Claude Tag API, beta)**

A request to the beta Claude Tag organization API may add a repository entry that corresponds to nothing the organization has available. The API answers with status 400 and echoes the rejected entries back in a string array named `repositories`, unchanged and in the request's order, so each one can be matched to what was submitted. This array sits inside `BetaRepositoryNotAvailableErrorDetails`, the details object for the code `repository_not_available`.

```
error_code: "repository_not_available"
repositories: array of string
```